A logistics company runs an internal assistant that drafts freight quotes. Its platform engineer has been told that retained request data should land in storage the company owns, and she wonders whether she must also build out encryption keys before starting.

Enterprise Frontier Safeguards (EFS), a beta offering on Claude Platform, treats these two resources differently. The company's own storage bucket is a requirement: EFS can't be used without one. The company's own encryption key, called a customer-managed key, is optional. When a workspace has no such key, it uses a key that Anthropic manages.

She can therefore begin with just the bucket. As an Organization Admin, she adds it from the Data retention page of the Claude Console, and the workspace relies on an Anthropic-managed key unless the team chooses to supply its own.